**Q: Every call to `claude-fable-5-2` from one workspace returns `invalid_request_error`, yet another workspace is fine. Could retention settings cause that?**

They could. Claude Fable 5.2 requires 30-day data retention, and on the Claude API a request from an organization or workspace that lacks it gets a 400 `invalid_request_error`.

This matters for teams arriving from Claude Opus 5, which is available under a legacy zero data retention arrangement, known as Legacy ZDR. Claude Fable 5.2 isn't available under Legacy ZDR unless Anthropic expressly authorizes it. If the failing workspace falls under such an arrangement, either enable 30-day retention for that workspace or confirm eligibility with your Anthropic account team.